Claude Fable 5 landed on the moon in Nate Schmidt's space-flight simulator test, given the same one-line prompt (build a rocket and land it on the moon) that the Cursor engineer had earlier given Claude Opus. Its first flight parked in low orbit and came back down, which looked like a failure until Schmidt read the transcript: the model had chosen to collect telemetry first to inform the next trip. A few attempts later there was a lander on the moon. Anthropic's July 2026 customer story puts the run at a couple of hours, against Opus's twelve-plus with no result.